**Worked example: a two-turn history, and where the pattern runs**

Keep-tail compaction summarizes the early part of a Claude conversation and resends the latest part unchanged. Suppose a history holds two turns about a recipe app and the second is to be kept. The compaction request to the Messages API, for Claude Opus 5.6, contains the first turn only:

```json
{
  "model": "claude-opus-5-6",
  "max_tokens": 16000,
  "messages": [
    {
      "role": "user",
      "content": "I am building a recipe app. Help me name the main entities in the data model."
    },
    {
      "role": "assistant",
      "content": "Start with Recipe, Ingredient, and Step. Add a RecipeIngredient entry that holds the quantity and unit for each ingredient in a recipe."
    }
  ],
  "compaction": { "type": "summarize" }
}
```

The response returns a compaction block holding the summary. The follow-up request opens with that block, continues with the second turn as it was, and ends with the new `user` message. Both requests carry the beta header `compact-2026-09-04`.

**Platforms.** The feature is in beta on six: the Claude API, Claude Platform on AWS, Amazon Bedrock, Amazon Bedrock (bedrock-runtime), Microsoft Foundry and Claude Models on Google Cloud (Google managed). On `bedrock-runtime`, calls go through the InvokeModel API and the beta is sent in the request body.

**Models.** On the Claude API, the `model` field can name any of these:

- Fable: `claude-fable-5-2`, `claude-fable-5-1`, `claude-fable-5`
- Mythos: `claude-mythos-5-2`, `claude-mythos-5-1`, `claude-mythos-5`, `claude-mythos-preview`
- Opus: `claude-opus-5-6`, `claude-opus-5-5`, `claude-opus-5`, `claude-opus-4-8`, `claude-opus-4-7`, `claude-opus-4-6`
- Sonnet: `claude-sonnet-5-6`, `claude-sonnet-5-5`, `claude-sonnet-5`, `claude-sonnet-4-6`
- Haiku: `claude-haiku-5-5`

The model list differs by platform. Claude Opus 5.6, for instance, is supported on Amazon Bedrock (bedrock-runtime) but is not among the models for Amazon Bedrock.